How many tokens did a streamed reply produce? A Python program using the Claude API reads that number from the complete message, which it fetches after the text loop ends and before it leaves the `with client.messages.stream(...) as stream:` block. The method that supplies the message is `stream.get_final_message()`, and the count sits in `usage.output_tokens`.

```python
with client.messages.stream(
    model="claude-opus-5-6",
    max_tokens=64000,
    messages=[{"role": "user", "content": "Write a limerick about rain"}]
) as stream:
    for text in stream.text_stream:
        print(text, end="", flush=True)
    final_message = stream.get_final_message()  # still inside the with block
    print()
    print(final_message.usage.output_tokens)
```